With `disableDirectMcpSkills` set to `true` in managed settings, Claude Code turns off skills from MCP servers other than claude.ai connectors. The effect is limited to skills: those servers still provide their tools, and claude.ai connectors still provide their skills. A `true` from any one admin source is enough to keep the skills off.

```json
{
  "disableDirectMcpSkills": true
}
```